Slack's 3-second ack window is the time an app has to answer an event with a 2xx response; any event not answered in that time is retried. Because of it, the Slack × Claude Managed Agents bridge in Anthropic's claude-quickstarts repository must return before the agent's session finishes. Its handler for Slack events verifies the signature, dedupes on `event_id`, fires `kickoffAgentSession()` without awaiting it, and returns 204 immediately.